When users in an organization that has approved certain marketplaces still load Claude Code mods (plugins running code inside Claude Code) from arbitrary folders through `--plugin-dir`, the cause is a marketplace allowlist used alone. Under that setup, session-written mods from Claude load too, provided `skills-dir` is on the allowlist. The setting that closes these two routes and leaves the approved marketplaces is `disableSideloadFlags`. It doesn't close everything: a plugin synced from claude.ai remains a way in, as does a skills-directory plugin unless `skills-dir` is absent from the allowlist.